**Are "full summary" and "nothing" my only choices for thinking text in a Claude stream?**

*I was under the impression that the thinking display setting had just `"summarized"` and `"omitted"`. A summary is too long for my tool-running agent's activity feed.*

There are two more values, both in beta. Like the others, they control what `thinking_delta` events carry in a Claude Messages API stream.

- `"updates"` (beta) streams only the progress updates that some models write between tool calls. Not every model writes them.
- `"titles"` (beta) streams short thinking titles that say what Claude is working on, with at most one title in each delta.

For an activity feed, `"titles"` gives brief labels for the current work, while `"updates"` gives the notes written between tool calls. With `"updates"`, a thinking block that holds reasoning still sends at least one `thinking_delta` with an empty `thinking` string.